`$vectorSearch`, `$search`, `$rankFusion` and `$graphLookup` are the four MongoDB stages that the Claude Cookbook's MongoDB Atlas recipe lifts into the custom tools of an agent on Claude Managed Agents. `$vectorSearch` performs vector search and `$search` performs full-text search. `$rankFusion` produces a hybrid of those two using reciprocal rank fusion (RRF) and needs MongoDB 8.0 or later. `$graphLookup` traverses the data as a graph. All four operate on the same documents that the agent reads, writes and persists its decisions to.